A machine learning engineer at an assessment company wonders how much a change of model can move accuracy on marking student work and on turning static handouts into something students can fill in.

Pensive, which builds AI teaching assistants on Claude, reported figures for both tasks in its Claude case study. Switching to Claude 3.5 Sonnet brought a 20% increase in grading accuracy and a 15% increase in accuracy when converting PDFs into interactive worksheets. The case study's summary list puts the gain from that switch at 15-20% higher accuracy. Claude 3.7 Sonnet then added a further 5% accuracy improvement. The PDF conversion matters beyond formatting, because Pensive uses those interactive worksheets to build an accurate AI tutoring experience. These are results Pensive saw in its own product.